Tomás maintains the catalog for an online store whose shoppers compare products line by line. He wants one version of each listing that is scannable and heavy on detail, generated alongside softer copy for other channels. The Claude Cookbook's orchestrator-workers tutorial (December 19, 2024, in Python) shows how: an orchestrator LLM names the subtasks, and a worker LLM writes each one from its type and description.

In the tutorial's sample run for an eco-friendly water bottle, the orchestrator created a technical-specifications subtask asking for a feature-focused description of materials, construction, certifications and measurable sustainability metrics. That worker returned a Markdown spec sheet with headings and bullet lists. It covered materials and construction, environmental certifications, sustainability metrics, durability, physical dimensions, compliance testing and supply chain. The figures in it were generated rather than supplied, so Tomás has to check such values against his real product data.